**Q: Our Search Console clicks never match the sessions in analytics, and neither matches conversions. My manager wants an SEO results report next week. Does the Search Console Skills plugin by Automations.app have anything for this?**

It does: `sc-click-session-reconciliation`. The plugin's Claude marketplace listing says that this skill explains the differences among three kinds of measurement, namely authorized Search Console clicks, analytics sessions and business conversion events. The listing places that work before an SEO outcome report is created, so in your case it would come ahead of drafting the report for your manager.